Waiting for a streamed response to finish in the Anthropic Python SDK needs no manual loop over the `MessageStream`. The method to pick depends on what you want once the stream has been fully read. For the text content blocks joined together, use `get_final_text()`. For the whole accumulated `Message` object, use `get_final_message()`. If the goal is simply to block until the end, call `until_done()`.

```python
with client.messages.stream(
    max_tokens=1024,
    messages=[{"role": "user", "content": "Name three rivers."}],
    model="claude-sonnet-5-6",
) as stream:
    print(stream.get_final_text())
```

With the synchronous `Anthropic` client shown, no `await` is used.